While writing a structural load calculator for deck builders, a developer finds two code samples that make Claude reason before answering. One contains `budget_tokens` and the other talks about effort levels. She assumes they describe the same setup and starts merging them.

They belong to two topics that Claude Platform documents separately. Extended thinking has its page at `https://platform.claude.com/docs/en/build-with-claude/extended-thinking.md`, covering its parameters, the `budget_tokens` requirements and usage examples. Adaptive thinking is at `https://platform.claude.com/docs/en/build-with-claude/adaptive-thinking.md`, covering its setup, effort levels and usage examples for Claude Opus 5.6. The sample with `budget_tokens` should be checked against the extended thinking page. If her calculator runs on Claude Opus 5.6, the adaptive thinking page holds examples written for that model, and she can follow its setup from there.